Three questions come up when adopting Claude Commerce Agents: which rules are enforced, how a business's own systems are mapped, and what applies on other platforms. The first is answered in `safety.md`, the second in `backends.md`, and the third in `deployment.md`. All three files are kept in `docs/`, a directory of the anthropics/commerce-agents repository on GitHub.